An event type's `inputSchema`, the JSON Schema for subscription arguments in the Model Context Protocol (MCP) Events extension, SHOULD NOT be tightened in a way that rejects `arguments` it once accepted. SEP-3415 (created 2026-10-05, for protocol revision `2026-07-28` and later) gives the reason: refreshing a webhook subscription through `events/subscribe` sends those arguments again, and under the stricter schema the refresh would fail with `InvalidParams`.